**Q: If one client of our white-label chatbot service misuses Claude, does my whole Anthropic organization take the hit? That keeps me up at night.**

User profiles on Claude Platform exist for this situation. A business that serves end customers, whether as a platform, a gateway or a reseller of API access, registers each customer once with `POST /v1/user_profiles` on the Claude API and receives an ID that starts with `uprof_`. Sending that ID with the customer's requests attributes them to that customer. A safety enforcement action can then apply to the one client involved instead of your entire organization. The attribution depends on the ID being present: requests that carry no profile aren't attributed to any customer, so tag all the traffic you send on a client's behalf.